**Getting a fix-ordered list from existing scanner output**

A team that already runs security scanners and wants to know which results are valid, and what to fix first, can pass those results as a SARIF file to a beta feature in Claude Code. Every finding gets checked, and those judged valid come back in fix order. This is the triage function of the Claude Security plugin. Anthropic's guidance is to look over whatever the plugin rejected and to use a findings list only when its origin is trusted.